**Measuring headroom under an advisor cap**

To judge how much room a per-call advisor limit such as 2048 leaves, compare the tokens each consult actually produced with that limit. A count near 2048 shows that the advisor model almost used up its allowance. When using Claude Platform's beta advisor tool (`advisor_20260301`) with `max_tokens` on its definition, you find the count in the Messages API response: open `usage.iterations`, locate the matching `advisor_message` entry, and read `output_tokens`.